**If I download a Managed Agents transcript from the Console, do I get everything? Mine came out much shorter than the session was.**

Check whether something is typed in the **Filter events** box. In the Claude Managed Agents session viewer (Console sidebar, **Managed Agents**, **Sessions**; Developers and Admins only), the transcript can be copied or downloaded as JSON, and the export is filtered whenever a filter is active. Clear the filter to avoid a filtered export.

That box matches on ID, type, tool name or text, and pressing Enter steps between matches. The transcript itself is grouped by model request, and each group shows thinking, tool calls with their inputs and results, and streaming text.